Isolating one model, one service tier and one context window range in a Claude API usage report takes one query parameter for each. With the legacy Usage and Cost API, a Claude Console organization adds this to its call to `/v1/organizations/usage_report/messages`:

```text
models[]=claude-opus-5-6&service_tiers[]=batch&context_window[]=0-200k&bucket_width=1h
```

The result is hourly usage that satisfies every filter. The model goes in `models[]`, the tier in `service_tiers[]` and the range in `context_window[]`, the last of which is spelled in the singular. Anthropic recommends the beta Usage and Cost Analytics API for integrations that are being started now.